**Getting today's version of a page**

A ski resort concierge app has Claude read the lift status page. A guest complains that the app reported a lift as closed after the site already showed it open.

Claude's web fetch tool caches results, so what it returns may trail the live page. The `use_cache` parameter decides whether cached content is acceptable. Left unset, it is `true`. With `false`, the tool skips the cache and retrieves fresh content, at the price of higher latency.

The parameter needs tool version `web_fetch_20260309` or later, which includes `web_fetch_20260318`. An app still on `web_fetch_20250910` or `web_fetch_20260209` has to change the `type` first:

```json
{
  "tools": [
    {
      "type": "web_fetch_20260309",
      "name": "web_fetch",
      "use_cache": false
    }
  ]
}
```

Microsoft Foundry deployments hosted on Azure support only `web_fetch_20250910`, so cache bypass is unavailable there.